Fast mode is a Claude API option that runs Opus 5.5 with a faster inference configuration. It delivers up to 2.5 times the output tokens per second (OTPS), the rate at which a response is generated between its first token and its last. The price is two times the standard rate. The model itself is the same Opus 5.5, so fast mode changes how quickly tokens arrive and does not swap in a smaller model.